When a `for await` loop over Claude Managed Agents session events finishes without throwing, that does not prove that the agent is done. The stream may have closed quietly mid-turn, just as it may break with an error. The signal that a turn is over is the status event itself, so a TypeScript client keeps reopening the stream with `client.beta.sessions.events.stream(session.id)` until that turn-ending status has actually been read.